**A loan chart with controls in it**

Henrik is weighing a mortgage. Claude, open in his browser, has drawn a repayment chart in its reply, with a slider and a few buttons. The chart looks cramped on his laptop, and he is treating it as a fixed picture and squinting at the labels.

What he has is a custom visual, an interactive chart or diagram that Claude builds inline in the conversation. Once a custom visual appears, the user can interact with it by clicking buttons, adjusting sliders and expanding it to full screen. Henrik can move the slider, click the buttons and expand the chart to full screen to read it comfortably. He can also keep asking Claude follow-up questions.

Custom visuals are in beta and available to all Claude users on web and desktop, in both chat and Cowork. They don't render on Claude for iOS or Claude for Android.